# Decision guide: which filter narrows an artifact report?

The Claude API's beta Get Artifact Activity endpoint, `GET /v1/organizations/analytics/artifacts`, reports one day of artifact creation for an organization. Use `group_by[]` to see the result broken out per product, member or RBAC (role-based access control) group, and use `filter[]` to restrict what the result covers. This guide helps with choosing the filter.

**Is the question about a format?** Filter on `artifact_type`, giving a canonical artifact MIME type such as `text/markdown`, or `other`.

**Is it about sharing?** Filter on `is_shared` with `true` or `false`.

**Is it about where artifacts were made?** Filter on `product`. The surfaces that create artifacts are `chat`, `claude_code`, `cowork` and `chat_cowork_unified`. Send `chat_cowork_unified` only where Chat and Cowork unified is available, since the value is not accepted elsewhere.

**Is it about one person?** Filter on `user_id` with the tagged id (`user_...`) that appears in responses.

**Is it about a team?** Filter on `rbac_group_id`. A bare group UUID works, and so does the tagged `rbac_group_...` id found in responses and in the spend-limits API. Matching follows time-of-usage attribution, so anyone who held the group at any point during a covered UTC day is included.

**Does the question have several parts?** Write every entry as `dimension:value` and repeat the parameter, up to 100 entries. Entries that share a dimension are alternatives (OR), so `filter[]=product:chat` with `filter[]=product:cowork` covers either surface. Entries on different dimensions must all hold (AND), so `filter[]=product:chat` with `filter[]=is_shared:false` keeps only unshared artifacts from chat.